**An MCP tunnel's hostname is never reused**

Archiving an Anthropic MCP tunnel does not free its hostname for another tunnel. Anthropic assigns each tunnel a globally unique hostname and never reuses it. MCP server URLs are routed through a tunnel when their host is a subdomain of this hostname. In the Anthropic Terraform provider (`anthropics/anthropic`), a configuration reads it from the read-only `domain` attribute of the `anthropic_beta_tunnel` data source.

```hcl
data "anthropic_beta_tunnel" "private" {
  tunnel_id = "tnl_..."
}

output "hostname" {
  value = data.anthropic_beta_tunnel.private.domain
}
```